**Is `.Error.Error` a typo?**

*Spotted `failed.Error.Error.Type.Raw()` in our C# code that processes Claude message batch results. I was about to delete one `.Error`. Should I?*

Leave it as written, because the doubled `.Error.Error` is correct. For a failed request in the Anthropic C# SDK's Message Batches API, `item.Result.TryPickErrored(out var failed)` returns true, and the error type is read through the full path `failed.Error.Error.Type.Raw()`:

```csharp
await foreach (var item in client.Messages.Batches.ResultsStreaming(batch.ID))
{
    if (item.Result.TryPickErrored(out var failed))
    {
        Console.WriteLine($"{item.CustomID}: {failed.Error.Error.Type.Raw()}");
    }
}
```

Printing `item.CustomID`, the label set on the original request, shows which request failed. Canceled and expired requests are separate outcomes, checked with `TryPickCanceled` and `TryPickExpired`.